For a code-review bot, each run must look at one exact revision of a repository. Its author runs the agent in containers on his own hosts and keeps a side table that maps sessions to revisions, which he would rather not maintain.

The session itself can carry that pointer. In Claude Managed Agents (beta), a session has a `metadata` field, spelled `Metadata` in the C# and Go SDKs, and it is where you pass file references for a self-hosted sandbox, one running on your own infrastructure. A reference can be a commit SHA, as the bot needs, or an S3 path.

Setting the field doesn't fetch anything, since Anthropic doesn't mount GitHub repositories or files into self-hosted sandboxes. His launch script retrieves the session with `GET /v1/sessions/{session_id}`, reads the SHA from `metadata`, and places that revision in the working directory before any tool runs.